`flitiq_save_carrier` is one of the tools in the FlitIQ — FMCSA Carrier Intelligence plugin for Claude. The plugin's marketplace listing states that FlitIQ Pro and Team subscribers can save motor carriers to their FlitIQ pipeline directly from a Claude conversation, in addition to looking up data about those carriers.